Keepers at a zoo lost their feeding-schedule plugin entirely after an update was flagged. The developer had counted on last week's build taking over, as it does on the zoo's website host.

Claude Enterprise content scanning has no such fallback. While scanning is on, the plugin is withheld when the served version's `content_scan` is `processing`, `completed` with `fail` or `unknown`, or `errored` for a reason other than `scan_unavailable`. An earlier version is not served instead. To restore an organization-owned plugin through the Plugins API, the developer sends `POST /v1/organizations/plugins/{plugin_id}` with `served_version_id` set to an earlier version whose scan allows it, which pins the plugin permanently.

A `pass` or `warn` result is not sufficient alone. The plugin's installation settings must also make it available to the member, so a keeper whose value is `not_available` still finds it hidden.